An inside sales coordinator finally sends the quote for a request that had been on hold, and later can't find it in the list of paused jobs. She wonders whether it vanished and how long its form will be kept. On the private `Open work: <company>` page of Claude for Manufacturing (a reference plugin in anthropics/claude-plugins-official, not actively maintained), a paused line that is closed out moves to the `## Closed` heading with its date. Closing out means quoted, declined or withdrawn, or, for a sourcing event, decided and closed by the buyer. A Closed line has this form:

```
- <reference> | <state> <close date>
```

The close date is the first date after the reference. The files belonging to the line, such as its intake form, are dropped 90 days later.